Multilingual support and advanced reasoning on the model side, paired with scalability, flexibility and reliability on the infrastructure side, decided which technology BrainLogic adopted for its Latin American AI assistant, Zapia. In Anthropic's case study of the company, the first two qualities are credited to Claude and the other three to Google Cloud. Together they led BrainLogic to build on Claude on Google Cloud.